The Rippit plugin on the Claude marketplace, a data platform where Claude can pull verbatim quotes from full conversations, has four tools devoted to conversations and quotes. Two of them concern conversations and the other two concern quotes, as their names show:

```
read_conversations
show_conversations_preview
find_quotes
get_quotes_status
```